Before any enrichment happens, the user's text has to be broken into identifiers. Five kinds are sought: the first and last name, the company name or domain, a LinkedIn URL, an email address, and a job title, which serves as a matching hint. In an input such as `Jane Smith, VP Engineering, Notion`, that means a name, a title and a company. Extracting all of them is the first step that the enrich-lead skill of the Apollo plugin assigns to Claude.